**Questions and answers about the tools in the Voyado Customer Engagement plugin**

*What is the plugin, and where is it found?*

The Claude marketplace lists it among its plugins under the name Voyado Customer Engagement. Its stated purpose is to let people reach their Voyado Customer Engagement data, analyze it and build with it.

*How many tools does it provide?*

It provides three. The marketplace listing names them, in order, as FindDataTool, RunDataTool and SuggestImprovementTool.

*Does the plugin offer a way to give feedback to Voyado?*

Yes. Besides its data features, the plugin "Includes an optional tool for sending improvement suggestions to Voyado," in the words of the listing. The recipient of those suggestions is Voyado.

*Is sending suggestions required?*

No. The listing marks the suggestion tool as optional, and it is the only part of the plugin's description that carries that label.

*Which tool name corresponds to the suggestion feature?*

Of the three names, SuggestImprovementTool is the one whose wording matches the idea of improvement suggestions. The other two, FindDataTool and RunDataTool, have data in their names.

*How does someone get the plugin?*

The Voyado Customer Engagement page in the Claude marketplace shows a link labeled "Add to Claude", and that link opens in a new tab.